**Retrying Failed Downloads in the Zoom Plugin's Recording Download Pipeline**

The partner-built Zoom plugin in the anthropics/knowledge-work-plugins repository includes a Recording Download Pipeline guide, which copies Zoom Meeting cloud recordings to storage such as Amazon S3. The guide's `uploadToS3` function streams a file from Zoom into a bucket. To handle failed transfers, the guide wraps that call in a function named `downloadWithRetry`, built on the Node.js package `async-retry`:

```javascript
const retry = require('async-retry');

async function downloadWithRetry(file, meetingUuid) {
  return await retry(
    async (bail, attemptNumber) => {
      console.log(`Attempt ${attemptNumber} for ${file.file_type}`);
      try {
        return await uploadToS3(file, meetingUuid);
      } catch (error) {
        if (error.response?.status === 404) {
          bail(new Error('Recording not found'));
          return;
        }
        if (error.response?.status === 401) {
          await refreshAccessToken();
        }
        throw error;
      }
    },
    {
      retries: 3,
      factor: 2,
      minTimeout: 1000,
      maxTimeout: 10000,
      onRetry: (error, attempt) => {
        console.log(`Retry attempt ${attempt}: ${error.message}`);
      }
    }
  );
}
```

The catch block sorts errors by HTTP status. A 404 counts as permanent, so the code calls `bail`, the function that async-retry supplies for abandoning the operation, passes it the error "Recording not found", and returns. A 401 is treated as recoverable: the code awaits `refreshAccessToken()` and then rethrows, which makes async-retry run the download again. Every other error skips the refresh and is rethrown for another try.

The options object sets `retries` to 3, `factor` to 2, `minTimeout` to 1000 and `maxTimeout` to 10000. Its `onRetry` callback writes the attempt number and the error message to the console each time a retry happens.